**Q: Does the Anthropic Java SDK handle federated identity or OAuth logins? If so, since when, and can the token exchange point at one workspace?**

It does. Version 2.28.0 of the Anthropic Java SDK (2026-05-04) added three authentication features to the client: Workload Identity Federation, interactive OAuth and auth profiles. That release also added support for setting headers via the environment. Workspace targeting came one day later: version 2.29.0 (2026-05-05) allowed targeting a workspace for OIDC (OpenID Connect) federation token exchange. Use 2.28.0 or later for federation in general, and 2.29.0 or later when the token exchange has to be aimed at a specific workspace.